**How are "one of several types" responses modeled in Go?**

*Go has no sum types, so I'm curious how the Anthropic Go SDK represents a response value that can be one of several shapes. An interface, I guess?*

It uses a struct. A response union, a value that can be one of several variants, is flattened into a single struct listing all possible fields from each object variant. An illustrative union of `Dog` and `Cat`:

```go
type AnimalUnion struct {
	Owner    Person `json:"owner"`     // from Dog and Cat
	DogBreed string `json:"dog_breed"` // from Dog
	CatBreed string `json:"cat_breed"` // from Cat
	// ...
}
```

You can read such fields without converting first, as in `animal.Owner.Address.ZipCode`. If the union also allows primitive values, those sit beside the object properties as fields prefixed with `Of` and tagged `json:"...,inline"`.